**Too many tables to register one by one**

A data analyst at a school district, Farida, has dozens of database tables she wants browsable from Claude, and new ones appear each term. Writing a separate entry for every table in her Model Context Protocol (MCP) server would be tedious and would fall out of date.

Dynamic resources solve this. An MCP resource is data identified by a URI, and a dynamic resource uses an RFC 6570 URI template in place of a single URI. A template has a variable in braces, so one registration serves many URIs. A template such as `db://{table}` covers a whole family of tables, and `file:///{path}` covers files in a workspace.

Farida registers `db://{table}` once rather than once per table. Anthropic's `build-mcp-server` skill recommends a resource template for exposing "a dynamic family of things."